**Q: Where does the stock size come from in rfq-to-quote, and does anything check that the part actually fits it?**

In the path C2 build of the `rfq-to-quote` skill (Claude for Manufacturing plugin), where the model is made from the customer's drawing, the stock's material, form and size are taken as the drawing or its material spec states them.

A fit check follows. It compares the part envelope plus the cleanup allowance against the stock, and it gives the source of that allowance. A part that fits the stock only without cleanup is flagged. Stock is the third step of the build, after the new document is created and the first integrity check confirms that the document is empty.